Gamma considers itself an AI-native company, yet at the time of Anthropic's customer story it no longer felt sharp pressure to aggressively hire AI specialists onto its 16-person team. Jon Noronha, co-founder of the AI-powered presentation platform, gave the reason: "One benefit of models like Claude being so good is that we haven't had to build a huge team around AI." He said Gamma could concentrate on productizing the experience rather than training or fine-tuning models of its own.